API keys, Claude API access tokens and the cloud credentials of a self-hosted worker should stay where scripts can't use them when a Claude Managed Agents client relies on tool approvals. With any one of them, a script could send the approval event for its own call. The TypeScript reference custom tool loop would honor it, since it doesn't check who sent the first processed `user.tool_confirmation`.